**Do I still have to split my strict tools across requests?**

*On Claude Opus 5.5 we built a router that loads tools in small groups, because strict tool use allowed so few at once. Is that workaround needed on 5.6?*

Only if a single request would hold more than 256 strict tools. Claude Opus 5.5 allows 20 strict tools per request, and Claude Opus 5.6 raises that number to 256 as one of its higher schema complexity limits. Keep the grouping for any traffic that still goes to Claude Opus 5.5, where the cap remains 20. When you migrate the schemas, note that Claude Opus 5.6 returns a 400 error under strict tool use for most keywords that aren't part of JSON Schema, such as `nullable`.